**I want to audit API keys and list members through the Admin API. We access Claude via Claude Platform on AWS. Will that fly?**

It won't. Member, invite and API key endpoints are absent from the Admin API on Claude Platform on AWS, which offers five groups and nothing more:

1. Workspaces, on `/v1/organizations/workspaces`
2. External keys for customer-managed encryption keys, on `/v1/organizations/external_keys`
3. Telemetry destinations
4. Compliance settings, on `/v1/organizations/compliance_settings`
5. The Usage and Cost Analytics API (beta), on `/v1/organizations/analytics/usage` and `/v1/organizations/analytics/cost`

Calls to these use the AWS platform's base URL and credentials rather than the regular Admin API credentials.